**The async call reference**

Each async tool call, a custom tool call first answered with `status: "running"`, gets a short reference through the text that the Claude API adds to its results. Only Claude uses this reference. It is distinct from the call's `id`, and the application neither sends nor parses it. The reference can surface in Claude's responses or thinking, so anyone able to read those, including an application's users, can see it. Its presence doesn't prove that a result is real.